Priya reviews the security of a Linux agent platform whose list of allowed and denied paths has grown very long. She wonders whether a hostile command could swap the rules after they are prepared but before they take effect.

With Anthropic Sandbox Runtime (srt), a profile too large for the command line is handed to bubblewrap through an unnamed `O_TMPFILE` file. Because it never has a name, nothing can replace it between wrap and execution: not a sandboxed command, not another same-user sandbox with tmpdir writable, not a renamed directory above `TMPDIR`. Each sandbox the library starts gets its own PID namespace and a fresh `/proc`, so `/proc/<wrapping pid>` is out of reach.

One case is not covered. An unsandboxed process of the same user can read a pending profile through `/proc`, though it can already read the wrapping process's memory.